To review a contract the way a team wants, Claude might need to be told which clauses to flag, what the team's standard fallback positions are, and how the redline should be formatted. Anthropic's Claude Cowork product guide uses this "contract review" case as its illustration of a step-by-step playbook that is loaded automatically once a task matches. Inside a Claude Cowork plugin, playbooks of this kind are called skills.